Usage at one of her largest accounts has been sliding, and the head of customer retention at a small analytics vendor is taking the next call herself. Her instinct is to defend the product and offer fixes right away.

The call-types guide in the Common Room plugin's call-prep skill recommends a different order for what it labels a Save/Risk call, whose goal is to understand and reverse a negative trajectory.

Before the call, she identifies the specific decline signals, meaning what dropped and when, and checks for unresolved tickets. On the call, she acknowledges those signals without being defensive and asks questions before presenting solutions, which serves the "understand" half of the goal. For the "reverse" half, the guide says to have a concrete action plan ready. The plugin is partner-built and published in Anthropic's knowledge-work-plugins GitHub repository.